**StorageClass preflight in `cma-dispatcher`**

The storage preflight of `cma-dispatcher`, which provisions CMA sandbox pods on Kubernetes, differs by path. On the claim path, each volume claim template's StorageClass (or the cluster default) must exist, and `Retain` is a warning. On the direct path, when the template has no `workspace` volume, the result depends on the workspace claim size. With a size configured, the claim's StorageClass (or the cluster default) must exist, `Retain` again being a warning. With no size, a warning says an emptyDir backs `/workspace` and a suspend discards it.